The cached grammar for a structured outputs schema has two invalidation triggers on Claude Mythos Preview and models numbered 5.5 or lower. The first is a change to the structure of the JSON schema. The second applies when a Claude API request uses structured outputs together with tool use, and it is a change to that request's set of tools. The grammar is the compiled form of the schema that the API caches to speed up subsequent requests.